A tabletop-miniatures shop has a sourcing agent on the Claude API that compares paint suppliers over a long session. Some steps are simple, such as converting a price list into a table, so the developer added a router that picks a model turn by turn. The cheap turns now come with an unwanted effect: switching models mid-session invalidates the prompt cache.

The fix is to stop routing the main conversation. The main loop stays on one model from start to finish, so model changes no longer break its cache. When a simple sub-task appears, the harness spawns a subagent, a separate agent for that sub-task, running the cheaper model. The price-list conversion happens there. On Managed Agents, such a subagent is an entry in the `multiagent` roster.